**Q: I prefer the terminal interface. Can the Claude icon in my VS Code editor launch that instead of the chat panel?**

Yes, the Claude Code VS Code extension calls this terminal mode. With terminal mode on, the Claude icon in the editor opens the Claude Code CLI instead of the chat panel. Open VS Code's settings, search for `claudeCode.useTerminal`, and check the box for the **Use Terminal** setting.

Terminal mode requires the standalone Claude Code CLI, so install that first. The copy of Claude Code that comes with the extension is for the chat panel and doesn't provide the `claude` command.